**Q: `$.theme.set` resolved without an error in my Claude Code mod, so the backdrop must be on screen, yes?**

A resolved call doesn't tell you that by itself, so look at `isDrawn` in the result. `$.theme.set` (Claude Code v2.1.319 or later) resolves with `isDrawn: true` when an app connected to the session says it draws backdrops. Otherwise `isDrawn` is `false` and `reason` says why.

```javascript
const result = await $.theme.set({ backdrop: { scene: 'night-sky' } })
if (!result.isDrawn) {
  // result.reason says why
}
```

The `scene` field shown here needs v2.1.323 or later, and earlier versions use `id`. A backdrop appears behind the conversation in the Desktop app's Code tab, drawn by your `ui.render` hook for the `Backdrop` component. The terminal doesn't draw backdrops.